**Worked example: tracing one fraud case through MongoDB Atlas**

In the Claude Cookbook fraud-review agent built on Claude Managed Agents, one `transaction_id` is enough to reconstruct a case. This Python example follows `txn-review-struct` with `pymongo`. Here `db` is the database, `coll` is the `transactions` collection, and `run_start` is the UTC time captured before the run began.

```python
case = "txn-review-struct"
txn = coll.find_one({"transaction_id": case}, {"_id": 0, "embedding": 0})

decision = db["transaction_decisions"].find_one(
    {"transaction_id": case, "created_at": {"$gte": run_start}}, {"_id": 0}
)

events = (
    db["audit_events"]
    .find({"transaction_id": case, "timestamp": {"$gte": run_start}}, {"_id": 0})
    .sort("timestamp", 1)
)

txn_mandate = coll.find_one({"transaction_id": case}, {"mandate_id": 1, "agent_pk": 1})
if txn_mandate and txn_mandate.get("mandate_id"):
    receipt = db["mandate_receipts"].find_one(
        {"mandate_id": txn_mandate["mandate_id"]}, {"_id": 0}
    )
```

The first query reads the operational record, which moves from pending to approved or rejected. It returned `lane=structuring` and `status=rejected`, where a lane is the category of the case.

Next comes the immutable verdict in `transaction_decisions`, with its `decision`, `reviewed_by` and `confidence_score` fields. The values were `reject`, `human` and `0.9`.

The third query lists the append-only `audit_events` trail in time order. This case had one `escalated_to_human` event with `severity=warning`. Its `event_data` keeps both opinions, the agent's `recommended_decision` and the reviewer's `human_decision`, and both were `reject`.

The last lookup uses a different key. A receipt in `mandate_receipts`, the collection that powers double-spend detection, is found by the `mandate_id` stored on the transaction.

Only the decision and audit queries carry `{"$gte": run_start}`. Those two collections are append-only, so the filter limits the results to the current run.